Where will the agent run, and how open is its network access? A developer building a weather-data charting agent for a sailing club has to answer both before the first run.

In Claude Managed Agents (beta header `managed-agents-2026-04-01`), the answers go in the `config` object of a CreateEnvironment request. Sessions later reference the resulting environment through `environment_id`.

- `config.type` selects `cloud` or `self_hosted`.
- `config.networking.type` selects `unrestricted` or `limited`. Networking is a union, and its exact shapes are defined in the SDK types, which is where to look before choosing `limited`.
- `config.packages` is an object that sits alongside them.

A cloud environment with unrestricted networking looks like this:

```json
{
  "name": "weather-charts",
  "config": {
    "type": "cloud",
    "networking": { "type": "unrestricted" },
    "packages": { }
  }
}
```

The Go SDK method is `client.Beta.Environments.New`.